**Your own retries on top of the SDK's: the async tool exception**

Wrapping Anthropic SDK calls in your own retry loop is normally discouraged. Async tools on the Claude Messages API are an exception, because tool work that takes minutes may be running in your application when a request fails. If that work has to outlast the SDK's retries, catch overload and connection errors and send the request again while calls are running. Put a delay between attempts, and cap them with a limit.